**`context_management`, `cache_control`, and `fallbacks` in a thread error**

`error.details.unsupported` explains a rejected request on a message thread (beta, Claude Messages API). Three of its values:

- `context_management`: the request uses context management or compaction that threads don't support.
- `cache_control`: it has more than 4 `cache_control` breakpoints.
- `fallbacks`: it sets `fallbacks`, and the organization can't use `fallbacks` with threads.

New values can be added by the API. On an unrecognized one, send the full conversation without `thread`.